**The Unlinked status after reuse of an old refresh token**

**Unlinked** is what a Linked billing customer shows once their connection has ended, and reusing a replaced refresh token can cause it. In Claude Platform OAuth (beta), each refresh replaces the refresh token that was sent. If that old token reaches `auth.claude.com` more than 30 seconds after its replacement, the request gets `invalid_grant` and the connection ends. Every token is revoked, and nothing can bill that customer until they link again.